**I thought SPIFFE IDs always follow `/ns/.../sa/...`. Can I assume that layout in my Anthropic federation rule?**

Don't assume it. Operators define SPIFFE ID path conventions, so in Workload Identity Federation for the Claude API, the rule's `subject_prefix` matcher (compared against the token's `sub`, the SPIFFE ID) has to mirror whatever paths your registration entries use.

Two schemes are widespread:

- `spiffe://<trust-domain>/ns/<namespace>/sa/<service-account>` is what the `ClusterSPIFFEID` resource in spire-controller-manager emits by default.
- `spiffe://<trust-domain>/host/<hostname>/<service>` is used for workloads on VMs and bare metal.

A prefix built on the namespace layout won't match an ID in the host layout, so read your entries before writing the rule.